Dana, an IT administrator, reads a help desk ticket from a worried developer. He saw a `claude://code/new` address posted by a stranger on a forum and asks whether one click would silently point his Claude Desktop at the stranger's server.

The address is an SSH link, which opens Desktop's page for starting a new Claude Code session on the host named in its `ssh_host` parameter. Such links require Claude Desktop v2.110.0 or later. Anyone can write one, so Desktop limits what a link does. In particular, Desktop asks the user to confirm before it selects the SSH connection, and it fills in any prompt from the link without sending it.

Dana replies that the confirmation is his checkpoint. He should check the host and folder before he confirms, and not confirm a host that he doesn't recognize.